Orders in a custom-furniture shop's system move through labels like "pending", "done" and "cancelled". Wiring Claude to a slow quoting tool, the developer copied whichever label the order had straight into the tool answer's state field. The first request came back rejected.

That field is `status` on a `tool_result` block, part of async tools in the Claude Messages API. It takes exactly three values: `"running"`, `"completed"` and `"failed"`. Anything else returns a 400 `invalid_request_error` containing `Input should be 'running', 'completed' or 'failed'`.

The shop's code needs to translate its own labels into one of those three before sending. A quote still being worked out becomes `"running"`, a finished quote becomes `"completed"`, and one that broke becomes `"failed"` with text saying what failed. The shop's own label can still appear as text in `content`:

```json
{
  "type": "tool_result",
  "tool_use_id": "toolu_quote_1",
  "status": "running",
  "content": [{"type": "text", "text": "Order state: pending."}]
}
```